An unlabeled key can be identified for Compliance API use from its opening characters. If it has no Compliance API access and is meant for calling Claude models, it is a Claude API key, starting `sk-ant-api03-`. Coverage of the Admin API, the Activity Feed and Safety Cases (the last only for keys created while the Safety Cases API is available) belongs to a Console Admin API key, starting `sk-ant-admin01-`. Coverage of all endpoints apart from parts of the Safety Cases API belongs to a Compliance Access Key, starting `sk-ant-api01-`.